No registered OIDC issuer exists at a small film post-production studio, yet its developer wants Claude to query the render-queue tools on the studio's network this week.

MCP tunnels on Claude Platform, a research preview on the Claude API, connect a workspace to private Model Context Protocol (MCP) servers. The recommended authentication method, programmatic access through Workload Identity Federation, requires such an issuer. The other choice is manual authentication, in which the developer supplies static credentials herself:

- the tunnel token, taken from the Claude Console
- a server certificate signed by a CA that she registers in the Console

Anthropic does not connect to the tunnel until a CA certificate is registered. The studio is responsible for securing the tunnel token and TLS private keys, and for renewing the server certificate before it expires.